**Telling a research project as a story: the idea behind Skill 8**

The Bio-Research plugin, kept in the GitHub repository anthropics/knowledge-work-plugins, includes a skill called scientific-problem-selection, which is divided into numbered individual skills. The last of them is "Skill 8: Integration and Synthesis". It draws everything from the previous skills into a coherent project plan and communication strategy, so that the researcher ends with a complete package demonstrating thoughtful problem selection and rigorous planning.

Skill 8 rests on one core principle: "Tell a compelling story with your choices". The reason it gives is that humans love stories. It names six elements that a project's story should have:

- **Setting**, meaning the background and the framing of the problem.
- **Problem statement**, which is the question being tackled.
- **New idea or approach**, the researcher's angle.
- **Iteration**, the cycle of inquiry.
- **Conclusion**, covering what was learned and/or what is now possible.
- **Passion**, defined as authentic enthusiasm.

Three of these receive closer definition. The problem statement has to be clear while meeting two opposing demands. It should be general enough to be interesting and to connect to a broad principle, yet specific enough to be distinctive and tractable.

The new idea is described along two lines: whether the angle is one of perturbation, measurement or theory, and whether it is a matter of logic or of technology.

Iteration is written as a loop in four steps: "we wondered X → did Y → found Z → interpreted as W". A question leads to an action, the action to a finding, and the finding to an interpretation.